**We run server-side fallback together with message threads on the Claude API. After a fallback model answers, does the SDK helper try to continue, hit a 404, and only then recover?**

No failed round trip is involved. The SDK helper for message threads (beta) checks `usage.iterations` on the response. A `fallback_message` entry there means that a fallback model wrote the reply, and since a thread keeps one model, the API doesn't store that turn. The helper retains the response in its own copy of the conversation, and on the next turn it goes directly to a new create request with the full conversation. That request uses the same `model` and `fallbacks` values you configured, so the helper doesn't switch the conversation to the fallback model for you.